**Q:** When someone archives or edits a workspace on Claude Platform on AWS, what kind of CloudTrail event is that, and which permission did they use?

**A:** Workspace calls are Management events, CloudTrail's type for control-plane operations, as opposed to the Data events used for inference. The routes under `/v1/organizations/workspaces` map to these IAM actions in the `aws-external-anthropic` namespace:

```text
POST /v1/organizations/workspaces               CreateWorkspace
GET  /v1/organizations/workspaces               ListWorkspaces
GET  /v1/organizations/workspaces/{id}          GetWorkspace
POST /v1/organizations/workspaces/{id}          UpdateWorkspace
POST /v1/organizations/workspaces/{id}/archive  ArchiveWorkspace
```

An edit uses `UpdateWorkspace`. Archiving uses `ArchiveWorkspace`, a separate action, so a role can be allowed to edit workspaces without being allowed to archive them.